**One retry, one conversation, one stored choice**

Retry a single time, change only the affected conversation, and save that change with it, since the Claude API doesn't store the setting between requests. This is the pattern for the "bound to a different conversation" 400 on preserved-thinking models such as `claude-fable-5-2`. Normal requests carry `"error"` and the beta header `thinking-binding-controls-2026-08-01`, so failures surface as a 400 on every model. Log each one. Should the identical error follow the retry, the setting never arrived. The stored choice is `prefix_mismatch_behavior: "drop_block"`, sent on every later request of that conversation.